**Proposed diffs in the Claude Code VS Code extension**

Proposed diffs in the Claude Code extension for VS Code changed in two ways with version 2.1.337, released December 4, 2026. Saving a proposed diff accepted the edit, and the user did not have to click in the diff first. In addition, the diff's Accept and Reject icons showed at once when it was beside a Claude tab.